**Stopping unrelated CLAUDE.md files from loading in Claude Code**

In a Claude Code session launched at the root of a repository, the CLAUDE.md instruction file in any subdirectory can enter context on demand. That can include files from places you never touch, such as a package another team owns, a legacy area, or a vendored subtree. You can keep those files from ever loading by naming them with a path or a glob pattern. The setting that holds those entries is `claudeMdExcludes`.